`sslSocketFactory(...)`, `trustManager(...)` and `hostnameVerifier(...)` are the HTTPS/SSL settings on `AnthropicOkHttpClient.builder()` in the Anthropic Java SDK. Most applications should leave all three uncalled and rely on the system defaults. Those defaults include special optimizations, which can be lost when the implementations are modified. The `your...` variables below stand for objects that the application supplies.

```java
AnthropicClient client = AnthropicOkHttpClient.builder()
    .fromEnv()
    .sslSocketFactory(yourSSLSocketFactory)
    .trustManager(yourTrustManager)
    .hostnameVerifier(yourHostnameVerifier)
    .build();
```